**Glossary for the settings tables of self-hosted Claude Managed Agents**

**Settings file.** The YAML file from which the self-hosted server reads its settings. Credentials are never written in it.

**Credential source.** Either an environment variable of the server or the identity that the cloud attaches to the host. The server reads its credentials from these.

**Key.** A setting's name in the file, with dots marking nesting. `logging.format` means the `format` key inside the `logging` section.

**Variable.** The environment form of a key, which most settings have. Its name starts with `CMA_` and continues with the key in capitals, two underscores replacing each dot. `logging.format` yields `CMA_LOGGING__FORMAT`, and `server.addr` yields `CMA_SERVER__ADDR`.

**File only.** A label for a setting that has no variable, so the file is the one place to set it.

**Environment only.** A label for a setting that must stay out of the file. Finding it there stops the server from starting.

**`bedrock` only, and labels like it.** The setting applies to a single provider, store or secret manager. Setting it while another one is in use prevents startup, so clear such settings when you switch.

**Unknown key.** A key in the file that the server doesn't recognize. The server won't start with one present, and its error tells you where the key is.

**List.** A value with two spellings. The file takes an ordinary YAML list, and a variable takes one string with commas separating the items.